**Q: No SDK, plain HTTP. What format does a streamed Claude API response come back in?**

It comes back as Server-Sent Events (SSE). Each event consists of an `event:` line giving the event name and a `data:` line holding a JSON object. The object's `type` field repeats the event name. Two examples:

```
event: content_block_stop
data: {"type":"content_block_stop","index":0}

event: message_stop
data: {"type":"message_stop"}
```

Because the name appears in both places, your parser can branch on either the `event:` line or the `type` in the parsed JSON. The body is a series of such events, each with its own JSON payload, so parse the `data:` line of each event separately.